`/ultrareview --post` changed its behavior in Claude Code 2.1.269, released on September 11, 2026. Before that version, it started a second cloud session in order to post the pull request (PR) comment. After the change, it posted the PR comment directly once the findings arrived and then printed the link to that comment.

```text
/ultrareview --post
```